**I'm new to running the Claude apps gateway. A teammate's `spend.metered` events have no `billing_group` and no "ignored" flag either. What should I ask them to check?**

When an event has neither `billing_group` nor `billing_group_ignored`, start with three things on the developer's machine. First, confirm they've set `attributionProject`, the Claude Code setting that names the group their spend is logged under. Second, confirm they run Claude Code v2.1.327 or later. Third, confirm they trust the repository's folder, since a repository settings file like this `.claude/settings.json` applies only once the folder is trusted:

```json
{
  "attributionProject": "payments"
}
```

If all three pass, ask whether they signed in before `billing_group_tag` was set on the gateway. In that case they should run `/login`.